A string model id, such as `"claude-fable-5-2"`, works for every Claude model on every version of the Claude API Go SDK. It reaches a current model even when the installed release has no typed `anthropic.ModelClaude*` constant for that model. The constants carry no such guarantee, since they lag model launches, so the SDK release notes should be checked before assuming that one exists for a current model.

```go
Model: "claude-fable-5-2",
```